Two students share a capstone project on GitHub. Dana works on a native Windows desktop, and Omar has checked out the branch of a pull request that Dana opened. Both want Claude to keep following up after its review, and neither gets that.

They are asking for a watch, Claude Code's ongoing work on a pull request, which starts after `/ship`'s review or with `/steward`. Each has hit a case where no watch can start.

On native Windows, a watch can't start when Git for Windows is missing or when Claude Code is older than v2.1.339. Dana installs Git for Windows if she lacks it, and for an old version she runs `claude update` in her shell and restarts `claude`.

Omar's case is different: on GitHub, no watch can start when someone else opened the pull request. In both cases, `/ship` can still review the change.